**Handoff memo: rebuilding our memory editor outside Python**

To the teams taking over the editor for our Claude Managed Agents memory store (beta), which holds what our agents remember across sessions.

The Python prototype reads a memory, lets a person edit it, and saves it. The save is the part to preserve, because it guards against overwriting a concurrent write. `mem` is the memory as it was read, and `store` is its memory store:

```python
client.beta.memory_stores.memories.update(
    memory_id=mem.id,
    memory_store_id=store.id,
    content="CORRECTED: Always use 2-space indentation.",
    precondition={"type": "content_sha256", "content_sha256": mem.content_sha256},
)
```

The `precondition` passes along the hash from `mem.content_sha256`, and the edit applies only if the stored content still matches it. On a mismatch, read again and retry.

Each team will need the matching create, update and retrieve calls.

- **Web team (TypeScript):** `client.beta.memoryStores.memories.create()`, `.update()` and `.retrieve()`.
- **Backend (Go):** `client.Beta.MemoryStores.Memories.New()`, `.Update()` and `.Get()`. Two of these three verbs differ from the other SDKs.
- **Desktop (C#):** `client.Beta.MemoryStores.Memories.Create()`, `.Update()` and `.Retrieve()`.
- **Scripts (Ruby):** the same names as Python, `client.beta.memory_stores.memories.create()`, `.update()` and `.retrieve()`.
- **Integrations (Java):** `client.beta().memoryStores().memories().create()`, `.update()` and `.retrieve()`.
- **Admin panel (PHP):** `$client->beta->memoryStores->memories->create()`, `->update()` and `->retrieve()`.
- **Worker (Rust):** `client.beta().memory_stores().memories().create()`, `.update()` and `.retrieve()`.

For checks from a terminal, the `ant` CLI offers `ant beta:memory-stores:memories create`, `ant beta:memory-stores:memories update` and `ant beta:memory-stores:memories retrieve`.

Whatever the language, update maps to `POST /v1/memory_stores/{memory_store_id}/memories/{memory_id}`, and retrieve is a `GET` on that same path.